The callback that signs assertions and the OAuth endpoint that issues tokens may be run by different teams with different certificate authorities. A self-hosted Claude Managed Agents server with the `oauth_exchange` supplier handles that by configuring each one apart. Give the token endpoint's PEM file path in `inference.credentials.exchange.ca_file` and the callback's in `inference.credentials.assertion.auth.ca_file`. Authenticating to the token endpoint uses `inference.credentials.exchange.auth.type`, and `exchange.auth` must be accompanied by `exchange.client_id`. Authenticating to the callback is mandatory, through `inference.credentials.assertion.auth.type` set to `mtls` or `bearer_file`.